# `client.beta.skills.list` and `client.beta.skills.delete` (Anthropic Python SDK)

`client.beta.skills.list(**params)` calls GET /v1/skills and returns a `SyncPageCursor[BetaSkill]`, a page object whose items are `BetaSkill` values. `client.beta.skills.delete(skill_id)` calls DELETE /v1/skills/{skill_id} and returns a `BetaDeletedSkill`. These are two of the four methods that the Anthropic Python SDK lists directly on the beta `client.beta.skills` resource: create, retrieve, list and delete. Below, `client` is the SDK client and `params` holds keyword arguments.

```python
page = client.beta.skills.list(**params)        # SyncPageCursor[BetaSkill]
deleted = client.beta.skills.delete(skill_id)   # BetaDeletedSkill
```